**Q: I'm brand new to MCP and writing my first Kotlin server. How do I tell clients which inputs my tool takes, and which ones can't be skipped?**

You describe them with a `ToolSchema`, passed as `inputSchema` to `server.addTool` in the Model Context Protocol (MCP) Kotlin SDK. Its `properties` argument is a JSON object made with `buildJsonObject`. Every parameter gets a separate `putJsonObject` block holding a `type`, such as `"string"` or `"number"`, and a `description`. The names of mandatory parameters go in the `required` list.

Here is a schema with one required string, as written for kotlin-sdk 0.16.0:

```kotlin
ToolSchema(
    properties = buildJsonObject {
        putJsonObject("state") {
            put("type", "string")
            put("description", "Two-letter US state code (e.g. CA, NY)")
        }
    },
    required = listOf("state"),
)
```

A forecast tool would have two `"number"` blocks and `required = listOf("latitude", "longitude")`.